Two identical bouquets arrived at one address, and the florist's delivery app charged for both. Its client loops over the call IDs in every "agent is idle" notice and places an order for each.

That loop is unsafe in a Claude Managed Agents (beta) session with async tools, where the agent keeps working while tool calls run. A call that stays open can be listed repeatedly:

```text
agent.custom_tool_use   E1
session.status_idle     requires_action, event_ids: [E1]
session.status_running
session.status_idle     requires_action, event_ids: [E1]
```

Here `E1` is the ID of the call's event, and it shows up in two idle events. The client should start an allowed call when its own `agent.custom_tool_use` event arrives, record the call's ID before starting it, and skip any ID that it has already run. Each call runs only once, however many idle events name it.